**Finding code that edits a Claude conversation between requests**

Code that alters `system`, `tools`, or an earlier message from one request to the next can trigger a 400 error on Claude models with preserved thinking, including Claude Sonnet 5.5 and Claude Fable 5.1, because each thinking block is tied to the content before it. Every such spot needs a fix, and an agent can look for them. In Claude Code, update the tool with `claude update`, open the repository where your requests are constructed, and send this prompt:

```text
/claude-api preserved-thinking-migration
```